**Q: My retry with a fallback credit token came back as a 400. Should I just show the user an error?**

Usually not yet. Fallback credit, the Claude Platform beta (header `fallback-credit-2026-07-01`) that bills a retry of a refused request on another model at cache read prices, redeems on the first try for most retries. When the API does reject one with a 400, send a simpler retry so that your user still gets an answer.

If continuing the partial response was rejected, resend the original request with the token. If that fails too, resend it with no token at the normal price. The exception is a refused response in which server tools have run: skip the tokenless retry there, because it would run them again.